Moving a quick test from application code to the terminal narrows the authentication choices for Claude Models on Google Cloud (Anthropic managed). An SDK client can be given a custom token provider or, outside Go, a Google credentials object. The `ant` CLI takes no such input. For local work, running `gcloud auth application-default login` prepares the one source that `ant` draws its token from for this offering: Application Default Credentials.